**I'm taking inventory of our Compliance Access Keys. Which of them can already open our Access Transparency transparency log?**

Every key that can read your organization's Activity Feed. Anthropic's transparency log, which is in beta, has no permission of its own: it accepts the same Compliance Access Key and the same `read:compliance_activities` scope as the feed.

Count your parent organization's keys too. A parent-level key that can read the feed can read an enrolled child's log by naming that child on each request.

Such a key reads the whole log, including the entry bundles. Those bundles hold the log's leaves, which are serialized event fields, so the key sees the fields themselves as well as the checkpoints and hashes.